# Troubleshooting `GET /v1/organizations/tunnels`

This entry covers the Anthropic Admin API endpoint that lists an organization's MCP tunnels. The endpoint is deprecated and superseded by `/v1/tunnels` on the Claude API.

**A known tunnel is absent from the list.** Check whether it was archived. The endpoint leaves archived tunnels out unless the request asks for them, because the boolean `include_archived` query parameter is `false` by default. Add `include_archived=true` to see them.

**Tunnels from other Workspaces appear.** That is what an unfiltered request does: without `workspace_id`, the list covers every Workspace. Pass a `wrkspc_`-prefixed Workspace ID as `workspace_id` to restrict it to one. The reverse also applies, so remove the parameter if only one Workspace shows up and the whole organization was wanted.

**Only 20 tunnels come back.** Twenty is the default of `limit`, the maximum number of tunnels per page. Raise it, up to 1000, or pass the response's `next_page` cursor as `page` to fetch the rest.

**The response has HTTP status 403.** Read `error.details.error_code` in the body. This endpoint can return the code `sandbox_egress_restricted` there with a 403. It can also return the general HTTP errors that any Claude API method may produce.

**An older integration needs to keep running.** Confirm that it sends `anthropic-beta: mcp-tunnels-2026-05-19` and holds the `org:manage_tunnels` scope. That combination works only during the migration window, after which the endpoint will be removed.